To see which regulatory gaps have been flagged and are still awaiting closure, a user of Anthropic's Regulatory Counsel plugin turns to its open gaps tracker. That plugin, named `regulatory-legal` in the claude-for-legal GitHub repository, surfaces gaps by diffing new regulations against a policy library. The tracker is provided by the skill named `gaps`, which runs with the command `/gaps`.

```
name: gaps
```